"Claude's access" is the area of Organization settings > Claude Tag (https://claude.ai/admin-settings/claude-tag) where admins manage both connectors and bundles for Claude Tag. A connector gives Claude its own credential for a tool. The area appears only once the "Enable Claude Tag in Slack" switch is on. Adding a connector or a bundle requires the Owner role or the Claude Tag Admin permission in the Claude organization.